`data` is the array that holds the results when the Admin API lists Claude Academy enrollments (one member's record in one course each) for a Claude Enterprise organization without HIPAA readiness enabled. Beside it is `next_page`, which is `null` in this response that fits on one page. The enrollment is shortened here:

```json
{
  "data": [
    {"type": "academy_enrollment", "id": "acen_01HXYZABCDEFGH"}
  ],
  "next_page": null
}
```

When `data` is empty, no enrollments count toward the organization.